**Where does my own customer ID go when I create a Claude API user profile?**

*I'm new to this endpoint and can't tell which fields are nested. Does my internal ID sit beside `name`?*

It goes one level down. In the body of `POST /v1/user_profiles` (Create User Profile), `name` and `metadata` are top-level fields. Your own identifier is `reference_id`, and it belongs inside `external_user_details` along with `account_status`, `country`, `entity_type` and `onboarded_at`:

```json
{
  "external_user_details": {
    "account_status": "active",
    "country": "US",
    "entity_type": "business",
    "onboarded_at": "2024-11-02T08:15:00Z",
    "reference_id": "user_12345"
  },
  "metadata": {},
  "name": "Example User"
}
```

Every field in `external_user_details` is optional. The object is not accepted under the legacy `user-profiles-2026-03-24` and `user-profiles-2026-08-18` beta headers, which take a top-level `external_id` instead.